**Casual, short and possibly frustrated: a realistic support message**

One to a few sentences, an informal tone, and perhaps some frustration or missing context: those were the traits Claude planned for a synthetic customer message in an example from the Claude Cookbook. Its starting point was the author of the text in production, a person typing into a support form or chat widget. The example comes from the August 2024 recipe on synthetic test data for prompt templates (Python, Claude API, `claude-sonnet-5-5`), where Claude invents values for template placeholders. The placeholder that holds this message is named QUESTION.